# How to list a user's Zoom meetings with the Zoom plugin's example code

The partner-built Zoom plugin for Claude, in the anthropics/knowledge-work-plugins repository, includes a meeting-lifecycle example in its rest-api skill. These steps follow its treatment of listing meetings.

**1. Make a single request.** Send a GET to the user's meetings path with a Bearer token:

```bash
curl "https://api.zoom.us/v2/users/me/meetings?type=scheduled&page_size=30" \
  -H "Authorization: Bearer ACCESS_TOKEN"
```

**2. Pick the list type.** The example documents three values for `type`: `scheduled` for future meetings, `live` for those currently active, and `upcoming` for meetings within the next 30 days.

**3. Follow the pages.** To collect every meeting, use `listAllMeetings`, which requests 300 per page, appends `data.meetings` from each response, and sends `next_page_token` back until the token comes back empty:

```javascript
async function listAllMeetings(accessToken, userId = 'me') {
  let allMeetings = [];
  let nextPageToken = '';

  while (true) {
    const params = new URLSearchParams({
      type: 'scheduled',
      page_size: 300,
      ...(nextPageToken && { next_page_token: nextPageToken })
    });

    const response = await fetch(
      `https://api.zoom.us/v2/users/${userId}/meetings?${params}`,
      {
        headers: {
          'Authorization': `Bearer ${accessToken}`
        }
      }
    );

    if (!response.ok) {
      const error = await response.json();
      throw new Error(`Failed to list meetings: ${error.message}`);
    }

    const data = await response.json();
    allMeetings = allMeetings.concat(data.meetings);

    nextPageToken = data.next_page_token;
    if (!nextPageToken) break;
  }

  return allMeetings;
}
```

**4. Expect failures to throw.** Each response is checked with `response.ok`. When that check fails, the function parses the JSON error body and throws an Error whose text includes `error.message`, so the caller sees the reason for the failure. The plugin's delete function handles errors the same way.

The first request carries no token, because `nextPageToken` starts as an empty string and the spread adds the parameter only when it has a value.